**Q: My code fetches memory versions from the Claude API and I was planning to catch an error for redacted ones. Which error should I expect?**

None, because the call succeeds. When the Claude API's beta Retrieve a Memory Version endpoint (`GET /v1/memory_stores/{memory_store_id}/memory_versions/{memory_version_id}`) is asked for a redacted version, it still returns the version object, with four fields set to `null`:

- `content`
- `path`
- `content_size_bytes`
- `content_sha256`

To tell whether a version, meaning one recorded change in a memory's history, was redacted, look at its `redacted_at` field. Branch on that field instead of on an exception, and make sure your parsing code tolerates `null` in those four places.